**Q: New to Claude Desktop at work. Popups vanish before I finish reading them, and in long chats I want all the messages to stay on the page. Is there a setting for either?**

Both are in the Accessibility group in Settings, which Claude Desktop v18.19841.1 (2026-12-01) added for third-party (3P) deployments. One option there makes popups stay on screen until you close them yourself. For long chats, turn off the option named Dynamic conversations, and every message of the chat stays on the page.

If you can't find the Accessibility group, check whether your copy of the app is older than that release.